The voice profile in Anthropic's Small Business plugin is a single shared record of how the business owner writes, kept in `voice-profile.md`. Its reason for being shared is stated in the file: "A correction made here fixes all of them," where "them" means the skills that read it. The file's example is an owner who strikes "just following up" once and should never see that phrase again from any skill.